**My understanding is that the text in a subagent file gets added on top of Claude Code's normal system prompt. Is that right?**

It isn't. A subagent defined in a subagent file doesn't receive the Claude Code system prompt. The Markdown body of the file, meaning everything below the closing `---` of the YAML frontmatter, becomes the subagent's system prompt. Claude Code supplies that prompt together with basic environment details, such as the working directory.

So the body stands in place of the Claude Code system prompt rather than extending it. When you write a file such as `.claude/agents/code-reviewer.md`, don't count on the subagent having seen anything from the Claude Code system prompt, and spell out the role and behavior you want in the body.